**The Claude API's error message begins with `model:` and then repeats my model ID. That proves the ID doesn't exist, doesn't it?**

It proves less than that. A `not_found_error` whose message starts with `model: <id>` is the response for two different situations: the model does not exist, or it exists and your organization cannot use it. The responses are identical, because the Claude API does not reveal whether a model exists to callers who cannot use it.

Parsing the message more closely won't separate the cases. Ask instead what you do have access to:

```
GET /v1/models
```

This lists the models that your organization can use. Compare your ID with the list to catch a typo or to pick an available model.